Refreshing every few seconds was how a wedding-planning site showed couples what its venue-finding agent was doing. The developer now wants updates to arrive continuously and assumes that a new permission request is ahead.

If the backend's role already reads session events, nothing has to be added. On Claude Platform on AWS, the IAM action `GetSession` authorizes both streaming routes of a Claude Managed Agents session:

```text
GET /v1/sessions/{id}/events/stream
GET /v1/sessions/{id}/threads/{id}/stream
```

The first streams a session's events, and the second streams a single thread within the session. `GetSession` is also the action behind the non-streaming reads of events, resources, threads and thread events, including the `GET /v1/sessions/{id}/events` call that the site was repeating. The existing `aws-external-anthropic:GetSession` grant therefore covers the switch.